**How can I see what our inference provider actually answered when a risk detection check failed? We self-host Claude Managed Agents.**

Search the server log for `call failed`. The `status` value on those lines is your inference provider's answer.

Before digging, retry once. When the page says "Failed" or "Last check didn't finish", click **Run check** or wait for the next check. The provider isn't always involved: a check also fails when the server shuts down while it runs.

If the failure repeats, read `status`, and then verify two things: the server's inference credential can call `claude-haiku-5-5`, and you've met the provider's requirements. When the tooltip on **Failed** says that the server's setup stopped the check, the server log has the reason for that too.